Event planner Mei-Ling just moved the design talk from 10:30 to 11:00 in the booking system. She worries that coworkers who book rooms through Claude Code will still be working from the old schedule, and she starts drafting a message to the developers asking them to refresh it.

No refresh is needed if the agenda is set up as an MCP resource whose function fetches from the booking system. A resource is data an MCP server offers for people to attach, and its function runs each time someone attaches it. Because the function asks the booking system for the agenda on every run, the next coworker who attaches it sends Claude the 11:00 time. For developers, the rule is to have the resource function pull from the system that keeps the data, so each attachment gets the latest version.